Two connections from a hosted shopping agent are open at once, and a QA engineer wonders whether products looked up on one could unlock cart changes on the other. He also wants to know whether the hosted version describes its tools differently from the other ways of running the agent.

The storefront-mcp-server in anthropics/commerce-agents, the MCP server that a hosted shopping agent on Managed Agents calls, executes its tools with `shopping_agent.executor`. It uses one executor per connection, and so one provenance record per connection. That record is what reads such as `search_products` write to and what gated cart writes such as `add_to_cart` depend on, so each of his two connections has its own.

On his second question, each tool is listed under the registry's description and input schema. The hosted agent therefore sees the same tool contract as the repository's other two paths.